A tagged Go struct can serve as the definition of a Claude tool's input, so the schema is generated from code. The `json` tag names a field and `jsonschema_description` explains it. A `jsonschema.Reflector` from `github.com/invopop/jsonschema` reflects the struct, and the resulting properties and required list are copied into the Anthropic Go SDK's `anthropic.ToolInputSchemaParam`.

```go
type GetCoordinatesInput struct {
	Location string `json:"location" jsonschema_description:"The location to look up."`
}

reflector := jsonschema.Reflector{AllowAdditionalProperties: false, DoNotReference: true}
schema := reflector.Reflect(GetCoordinatesInput{})
inputSchema := anthropic.ToolInputSchemaParam{
	Properties: schema.Properties,
	Required:   schema.Required,
}
```